For accounting work that repeats, a plain-English description of the process is what the user provides. The process then runs on schedule, and a log records each step taken. The name for what carries this out is Aura Flow, which appears in the Claude Marketplace listing for the agentic ERP Rillet under the heading "Delegate recurring accounting work."